Self-hosted runners and users' computers can hold files that a project's sessions left behind, such as output a session saved while working. Deleting the project does not erase them. For projects in claude.ai's new projects experience, these files are part of what remains after a Claude Enterprise organization calls Delete project, the Compliance API endpoint for removing a project.